Marisol Vega tutors high-school chemistry and uses Claude Code on a Pro account to build small practice-quiz scripts. A former student mentioned that something new was "hatching" in Claude Code, and she wanted to know whether her plan included it and how long she had to try it.

The feature was Buddy. A changelog entry on claude.com announced that Buddy was available in Claude Code and described it with the words "Now hatching on Pro, Max, and Ultra accounts through Jan 3." Pro was one of the three account types named, so her account was covered. The offer also carried an end date: the announcement gave availability through January 3, which meant Marisol needed to try Buddy by then. The entry said to begin by typing `/buddy` in Claude Code.